**Decision guide: choosing a skill in the AWS Startups Solution Architecture plugin**

Six skills make up the AWS Startups Solution Architecture plugin in the Claude marketplace: agentcore-patterns, cost-regression-check, hcls-stack-check, multi-tenant-isolation, self-hosted-llm-batch-inference and self-hosted-llm-serving. This guide matches the first four to the situations they are meant for.

**An automated agent publishes output under its own identity.** Choose agentcore-patterns when that output also carries weight in someone else's work. A reviewer whose verdict lands on a pull request is the plugin's own example.

**The question concerns an infrastructure-as-code change.** Choose cost-regression-check when the company pays its AWS bill from a fixed monthly ceiling, which is often funded by credits. The skill deals with pull requests and other changes to infrastructure defined in code, Terraform changes among them.

**The task is to check an AWS account's resources against a published list.** Choose hcls-stack-check. It reads the account's resource inventory, either pulled live from AWS Resource Explorer or taken from a local export, and reports two facts for each resource. One of those facts is whether the resource's service appears on AWS's published list of HIPAA Eligible Services.

**Several customers share one SaaS product on AWS.** Choose multi-tenant-isolation when the isolation between those customers, or tenants, is being designed or needs fixing. It fits a team that lacks a dedicated security engineer and has to make a leak between tenants structurally impossible.